"Connectors" is an item in the sidebar of Claude's Settings page, available in Claude Desktop and in Claude in the browser. Clicking it displays the connectors that are currently configured and provides options for adding new ones. This is where a user manages Custom Connectors, which link Claude to remote MCP (Model Context Protocol) servers hosted on the internet.